**Total beginner with Anthropic's Python SDK here. My manager wants the IDs and emails of people in our Engineering group on Claude Enterprise. Could someone show a minimal snippet?**

Call `members.list` with the group's ID (it starts with `rbac_group_`) and loop over the result:

```python
client = anthropic.Anthropic()

members = client.beta.organization.rbac_groups.members.list(
    "rbac_group_01UvWxYzAbCdEfGhIjKlMn", limit=100
)

for member in members:
    print(member.user_id, member.email)
```

Swap in your own group's ID. The client has to authenticate with an Enterprise Admin API key that can read groups, which is what the `read:rbac_groups` scope grants. Members come back oldest first, and only people who currently belong to one of your enterprise's organizations appear.